Anthropic's deployment guide is the starting point for admins setting up Claude Desktop on AWS, Google Cloud, or Microsoft Foundry. It walks through single sign-on (SSO), policy templates, and pre-rollout validation. Anthropic's June 22, 2026 announcement adds that customers can contact their account team for help planning the rollout.